The macOS Meeting SDK versioning and compatibility reference is a file in the Zoom plugin for Claude, a partner-built plugin kept in Anthropic's knowledge-work-plugins GitHub repository. Under its observed versions, it recorded the local Zoom macOS Meeting SDK package as `v6.7.6.75900`. For documentation, its baseline was the macOS Meeting SDK docs tree that was current at the time of the crawl that captured it.